`rubric`, the required grading field of `user.define_outcome` in Claude Managed Agents (beta), holds Markdown criteria that a separate grader checks on each iteration of the agent's work. Because each criterion is scored independently, it has to be explicit and gradeable. "CSV has a numeric `price` column" qualifies, while "data looks good" does not, and wording that vague makes the iterate, grade and revise loop noisy.

```python
# Python SDK
client.beta.sessions.events.send(
    session_id=session.id,
    events=[{
        "type": "user.define_outcome",
        "description": "Export the product catalog as a CSV file",
        "rubric": {"type": "text", "content": "- CSV has a numeric `price` column"},
    }],
)
```